Whenever one event seems absent, a construction company's sync job downloads the whole event history again, and its author wants a sensible starting point instead.

Claude Platform's Compliance API sets one for this case in the daily Security posture check. A row 10 mismatch means that the Security posture endpoint shows an attestation for a control and no stored activity matches it. Read the Activity Feed again from the newest activity already stored for that control. If none is stored for it, start from `attested_at`, inclusive. The 15-day wait before storing and flagging a placeholder (the stand-in for the missing activity) counts from `attested_at`, not from the day the job noticed the gap. On the first run for an organization there is no wait: the placeholder is stored at once, with no review.